**Getting rid of a plugin that lives in a Git repository**

Plugins that reach a Claude Enterprise organization through a marketplace synchronized from Git are removed outside the Plugins API. Either edit the repository so the plugin is no longer in it, or go to claude.ai and remove the marketplace. Sending the API a delete for one of these plugins only produces a `400`. The call `DELETE /v1/organizations/plugins/{plugin_id}` is for plugins in `manual` marketplaces, where it accepts any plugin and removes it for good.